Yusuf supports a logistics firm's knowledge tool, which picks between two search engines automatically. An answer looked thin, and he cannot tell which engine handled the question or why.

Python logging exposes that decision. The Claude Cookbook notebook "RouterQuery engine" (March 1, 2024), which runs a LlamaIndex `RouterQueryEngine` on Claude Opus 5.5, sets the root logger to `INFO` and streams it to standard output:

```python
import logging
import sys

logger = logging.getLogger()
logger.setLevel(logging.INFO)
logger.handlers = []
handler = logging.StreamHandler(sys.stdout)
handler.setLevel(logging.INFO)
logger.addHandler(handler)
```

In the notebook's run, each test query printed a line such as "Selecting query engine 0", giving the chosen engine's number followed by the reason. The logs also showed one POST to `https://api.anthropic.com/v1/messages` before that selection line and another after it. Yusuf adds the setup, repeats the question and reads the selection line.